**`runTool(name, input)`: dispatching among several tools**

`runTool` is a function you write yourself for a hand-written Claude API tool loop, the loop that executes Claude's requested calls and returns the results. It uses a `switch` on the tool name to route each call to the right code, and the loop around it stays the same as with one tool. A further tool takes two edits: a new entry in the `tools` array and a new case. In this TypeScript, `getWeather` and `getForecast` are your own lookups:

```typescript
function runTool(name, input) {
  switch (name) {
    case "get_weather":
      return getWeather(input.city);
    case "get_forecast":
      return getForecast(input.city);
  }
}
```